# Same number, different meaning: comparing Zoom RTMS enums

The enums of Zoom RTMS, the interface that streams Zoom media to a client, do not share one numbering scheme. The Zoom plugin's RTMS data types reference (`anthropics/knowledge-work-plugins`, `partner-built/zoom-plugin`) shows how four of them line up:

| Value | AUDIO_SAMPLE_RATE | MEDIA_RESOLUTION | RTMS_SESSION_STATE | RTMS_STREAM_STATE |
|---|---|---|---|---|
| 0 | SR_8K (8000 Hz) | not listed | INACTIVE (default) | INACTIVE (default) |
| 1 | SR_16K (16000 Hz) | SD (854x480 or 640x360) | INITIALIZE | ACTIVE (streaming) |
| 2 | SR_32K (32000 Hz) | HD (1280x720) | STARTED | INTERRUPTED (connection problem) |
| 3 | SR_48K (48000 Hz) | FHD (1920x1080) | PAUSED | TERMINATING |
| 4 | not listed | QHD (2560x1440) | RESUMED | TERMINATED |
| 5 | not listed | not listed | STOPPED | PAUSED |
| 6 | not listed | not listed | not listed | RESUMED |

Sample rates begin at 0 and resolutions at 1. A 5 marks a stopped session but merely a paused stream.

`RTMS_TRANSCRIPT_LANGUAGE` starts lower still, with -1 `LANGUAGE_ID_NONE` for none/auto-detect. There, 0 is Arabic, the first of 37 alphabetically ordered languages ending at 36 Vietnamese, and the default is 9 `LANGUAGE_ID_ENGLISH`. Variants get separate numbers: 2 Cantonese, 4 Chinese (Simplified), 5 Chinese (Traditional), 12 French (Canada) and 13 French (France).

`MEDIA_DATA_TYPE` differs in kind, since its values are flags merged by bitwise OR. A 9 there is audio plus transcript (`1 | 8 = 9`), a 3 is audio plus video (`1 | 2 = 3`), and `32` alone requests all media.